**`skills/<name>/SKILL.md` compared with `commands/example-command.md`**

`skills/<name>/SKILL.md` is a file layout for user-invoked slash commands in Claude Code plugins. The example-command skill in Anthropic's `anthropics/claude-plugins-official` repository states that this layout is "functionally identical to the legacy `commands/example-command.md` format". According to that skill, both are loaded the same way, and only the file layout differs. The example-plugin holds the two forms of its example command at these paths:

```
skills/example-command/SKILL.md
commands/example-command.md
```